**Getting a 400 when I send `user.tool_confirmation` for a call whose event shows `evaluated_permission: 'deny'`. Claude Managed Agents, tool set to `auto`. What gives?**

That call was never waiting for you. Under the `auto` permission policy, the server can deny a call outright. The tool-use event then has `evaluated_permission === 'deny'`, and `evaluation.evaluated_permission.reason_code` is `'high_risk'` or `'indeterminate'`. Such calls stay outside the confirmation flow: the agent receives an error tool result and the session keeps running. A confirmation sent for one returns a 400, which is the error you hit. Restrict your handler to events where `evaluated_permission === 'ask'`, the value that marks a call awaiting the client's decision.